**How much cheaper is it to send Claude requests as a batch, and does the discount cover output too?**

Both directions are discounted. Anthropic's Message Batches API, which processes large sets of Messages requests asynchronously, bills all usage at 50 percent of the standard Claude API prices. Input tokens cost half and output tokens cost half.

Batch rates are quoted per MTok, short for million tokens, so a figure of $5 / MTok means you pay $5 for each million tokens. As a worked case, Claude Opus 5.6 in a batch is $2 / MTok for input and $10 / MTok for output. A job that sends 3 million input tokens and generates 1 million output tokens comes to $6 plus $10, or $16.